**Office shorthand in a list of sites**

An IT helpdesk developer lists `intranet`, `localhost`, a server's IP address and `gov.uk` as places an agent may read. Claude Managed Agents (beta header `managed-agents-2026-04-01`) accepts none of these in `allowed_domains` or `blocked_domains`, the domain lists for `web_search` and `web_fetch`. The rejected values include:

- IP addresses in any form: IPv4, IPv6, bracketed, or numeric shorthand like `127.1`
- Bare top-level domains and registry suffixes such as `com`, `co.uk` and `gov.uk`
- Single-label names like `intranet`
- `localhost`, and hosts ending in `.localhost`, `.local`, `.internal`, `.localdomain` or `.invalid`
- Domains containing credentials or whitespace
- Labels that start or end with a hyphen

Replace an IP address with the site's domain name. For a suffix or single label, write a full domain such as `example.co.uk`.